**Why the invalid tool input schema error is rare in Claude Code**

The invalid tool input schema error (`tools.N.custom.input_schema: JSON schema is invalid`) normally doesn't appear, because Claude Code excludes MCP tools whose input schema would fail the API's validation at the moment it loads a server's tools. It can still occur. One case is when feature flag fetching is on but the flags haven't arrived; before v2.1.328, it could also happen with fetching off. Another case is a tool whose `$schema` declares a JSON Schema dialect other than draft 2020-12.